**Q: External users on our Claude product. Disqualified from EFS?**

No. A company can apply for Enterprise Frontier Safeguards (EFS), which is in beta, even when people outside the company use something it built on Claude. The application covers internal use, and coverage of the product depends on what those outside users can do.

The test is whether they prompt the model and receive open-ended responses. A product where they do is called a promptable offering, and the application doesn't cover it. Any product that isn't a promptable offering is covered by the same application as your internal use. To set up EFS for that kind of product, use one user profile for your whole application.